Black Duck MCP is the Model Context Protocol (MCP) integration offered through the Black Duck Security Scanner plugin in the Claude marketplace. According to the plugin's listing, it "brings Signal's AI-powered security analysis directly into Claude Desktop," where Signal refers to Black Duck Signal. The listing also notes that scanned source content is transmitted to Black Duck's remote analysis endpoint for processing.